**Runbook: leaving Claude Fable 5 to work unattended**

This runbook applies to an autonomous run, in which a harness (the program that sends requests to the model and manages the run) hands Claude Fable 5 a goal and lets it proceed.

**What the model brings.** Long-horizon autonomy is better on Claude Fable 5 than on Claude Opus 4.8. It completes goal-directed runs that span multiple days and retains its instructions well over long, complex tasks. It is also significantly more dependable at dispatching parallel subagents and keeping them going, and it reliably handles continuing communication with long-running subagents and peer agents.

**Before the first run**

1. Adjust client timeouts. At higher effort settings, one request on a hard task can take many minutes. Effort is the main control over the trade-off between intelligence, latency, and cost.
2. Revisit the streaming setup with those long requests in mind.
3. Update the progress indicators that users see. Steps 1 to 3 belong before the migration to Claude Fable 5, not after it.
4. Look for places where the harness blocks while waiting for the run to end. Autonomous runs on Claude Fable 5 can last hours, so consider restructuring those places to check on the run asynchronously. A scheduled job that looks in on the run is one way to do this.
5. Decide what happens when Claude Fable 5 declines a request while nobody is watching. Configuring a server-side or client-side fallback to Claude Opus 4.8 re-routes declined requests automatically.